**Rename or remove? Freeing the name `wait` mid-conversation**

Whether Claude ever called the custom tool decides the choice. If it did, pick a new name and apply it to each block defining the tool and to the earlier calls in `messages`. If it never did, the defining block can be deleted instead. Until one of these edits is made, referring to `wait` won't bring the async wait tool back. This situation arises in the Claude Messages API when a `tool_addition` block has defined a custom tool named `wait`, displacing the wait tool.